The Claude Enterprise Analytics API offers engagement and adoption data on all Enterprise plans. Its cost and usage endpoints depend on the plan type. They report per-user and organization-level token usage and cost over time and apply to usage-based Enterprise plans. For seat-based Enterprise plans, those endpoints reflect usage credits only.